A social studies lesson's subject, standard and supporting question have to be recorded where the lesson's documents can draw on them. The subject is stored as `"Social Studies"` in `shared.subject`, the standard is copied verbatim into `shared.standard_code` and `shared.standard_text`, and a single student-facing sentence goes into `shared.supporting_question`. Three more keys, `shared.vocabulary`, `shared.misconceptions` and `shared.look_fors`, follow the `references/lesson-json.md` schema. Anthropic's `k12-lesson-plan-creation` skill has Claude fill in this `shared` object of `lesson.json` at Step 5, the Output step.